**Checking that a new Skill works in a fresh Claude instance**

Whether a new Agent Skill works shows up when a fresh Claude instance uses it on related cases. The developer loads the Skill there and observes if the correct information is located, the rules are followed and the job gets done. Say the instance writes a query but leaves out the date filter for Q4. The developer reports exactly that to the authoring instance and might ask whether a section on date filtering patterns should be added. In this workflow the fresh tester is called Claude B and the authoring instance Claude A.